Adding the repository to a Swift project is only the first part of getting Claude into Apple's Foundation Models framework. The target has to declare the dependency as well, and a file that uses Claude imports both Apple's framework and the package:

```swift
import FoundationModels
import ClaudeForFoundationModels
```

The entry for the target's dependency list is `ClaudeForFoundationModels`, from the beta package Claude for Foundation Models.